`WEBHOOK_SECRET_TOKEN` is listed as an alias in the webhooks environment-variable reference of the Zoom plugin, a partner-built Claude plugin in anthropics/knowledge-work-plugins. It does not stand for a second credential. It holds the same Zoom webhook Secret Token as `ZOOM_WEBHOOK_SECRET` under alternate naming, and its value is found in the same place: Zoom Marketplace -> Event Subscriptions -> Secret Token.